A green `helm install` convinced the developer of a weather-briefing agent that setup was finished, until no sandbox could look up a hostname. The cluster was a new Google Kubernetes Engine (GKE) Standard cluster with its defaults untouched.

New Standard clusters use kube-dns with NodeLocal DNSCache by default. Anthropic's `cma-sandboxes` Helm chart, which runs each Claude Managed Agents (beta) session in its own pod, needs a top-level `gke` setting for that arrangement. Without it, the install succeeds but sandboxes can't resolve hostnames.

Print the upstream address first:

```bash
kubectl -n kube-system get svc kube-dns-upstream -o jsonpath='{.spec.clusterIP}'
```

Then add this line to `cma-values.yaml`, replacing `<address>` with the output:

```yaml
gke: {dns: nodeLocalCache, kubeDnsUpstreamIP: <address>}
```

Clusters on Cloud DNS, and kube-dns clusters without the cache, follow different rules.